Prosper Global, the humanitarian organization, reported that a research design it had estimated at roughly 280 hours was completed in about 20 hours with Claude. Nayid Orozco, who manages its Claude deployment, said the gain was not only in hours saved. According to Orozco, the depth of work expanded significantly, letting teams conduct more in-depth analysis and modeling than was previously possible.